Test scripts and production traffic can share one Claude API organization, and by default Messages API requests use committed Priority Tier capacity when it is available, falling back to other capacity when it isn't. To keep the test calls off that commitment, restrict them to standard tier capacity by setting `service_tier` to `"standard_only"`. The default behavior is the value `"auto"`. The choice concerns organizations with an existing commitment, as Priority Tier is legacy and no longer sold. In the Python SDK:

```python
import anthropic

client = anthropic.Anthropic()
test_reply = client.messages.create(
    model="claude-sonnet-4-6",
    max_tokens=1024,
    messages=[{"role": "user", "content": "Test prompt"}],
    service_tier="standard_only",
)
```